# Worked Example: Estimating a Claude Fable 5.1 Bill

Claude Platform quotes prices per million tokens (MTok). Suppose a summarization job sends 2 million input tokens to Claude Fable 5.1 and receives 400,000 output tokens.

**Base cost.** Claude Fable 5.1 charges $10 / MTok for input and $50 / MTok for output. Input comes to 2 × $10 = $20 and output to 0.4 × $50 = $20, so the job costs $40.

**Batch cost.** The Batch API takes 50% off input and output alike, which brings the same job to $20.

**On Claude Fable 5.2.** The newer model's base rates are $8 and $40. Without batching, the job costs $16 + $16 = $32.

**With prompt caching.** Caching bills writing content to the cache separately from reading it back. Consider 200,000 tokens of reference material on Claude Fable 5.1:

| Operation | Rate per MTok | Cost for 200,000 tokens |
| :-- | :-- | :-- |
| Ordinary input | $10 | $2.00 |
| 5-minute cache write | $12.50 | $2.50 |
| 1-hour cache write | $20 | $4.00 |
| Cache read | $0.25 | $0.05 |

The $0.25 read rate is 2.5% of this model's base input price, and that percentage is not universal. It applies to Claude Fable 5.2, Claude Mythos 5.2, Claude Fable 5.1 and Claude Mythos 5.1. Reads cost 5% on Claude Opus 5.6, Claude Opus 5.5, Claude Sonnet 5.6 and Claude Sonnet 5.5, and 10% on other models. A cost spreadsheet therefore needs a cache read rate for each model.